# Worked scenario: moving a webhook receiver to a new host

A team on the Claude API uses organization webhooks (beta, header `webhooks-2026-10-07`) and wants a new endpoint for a rebuilt receiver. The existing endpoint looks like this:

```json
{
  "id": "wep_011CZkZDf8HnUq2mTxRbVn4s",
  "url": "https://example.com/anthropic-webhooks",
  "name": "Enforcement actions",
  "description": "",
  "enabled_events": [
    "user_profile.enforcement_action_opened",
    "user_profile.enforcement_action_resolved"
  ],
  "state": "enabled",
  "disabled_reason": "",
  "created_at": "2026-10-20T19:00:00Z",
  "updated_at": "2026-10-20T19:00:00Z"
}
```

Anthropic doesn't send these two user profile events because their delivery isn't live, but a team can register for them and build its handler.

**Picking the address.** The new host is reachable only by IP address on port 8443, which breaks two rules. The `url` must have a public domain name and use HTTPS on port 443. The team sets up `https://hooks.example.com/anthropic`. Reusing the old address for a second endpoint wasn't possible while the first stayed enabled, since two enabled endpoints in an organization can't share a URL.

**Picking events.** A draft left `enabled_events` empty, to be filled in later. A create request must list at least one event type, so the team copies the array above.

**Counting slots.** The organization has 29 enabled endpoints and 2 disabled ones. That makes 31 of the 32 allowed, because disabled endpoints count. The new endpoint takes the last slot, and disabling the old one afterward won't free one.

**Capturing the secret.** The create response includes a `signing_secret` starting with `whsec_`. Getting the endpoint later returns an object without it, like the one above. The only other response that includes a secret is the one that replaces it, so the team stores the value securely right away.